A QA lead keeps seeing `the answer for <key> is no value the key can hold` in her Claude Code debug log, and the setting her mod's `settings.read` hook returns isn't applied. She wants to know whose code is at fault.

She begins by comparing her value with the key's entry in the settings reference. If it doesn't fit, she returns one that the entry allows. If it already fits, the bad value came from another mod's `settings.read` hook. She then turns off her other mods one at a time, asking her administrator for any that her organization deployed. After each, she starts the session with its usual flags and a new log path:

```bash
claude --debug-file ./settings-read-2.log
```

She searches each new file for the line. When it disappears, the last mod she turned off is the one that returned the bad value.